**The `document` content block and its sources (Claude Messages API)**

A block with `type: "document"` takes a `source` of one of five kinds. `base64` carries a PDF in `data` with `media_type: "application/pdf"`. `text` carries plain text in `data` with `media_type: "text/plain"`. `content` holds a `content` value that is a string or an array of text and image blocks. `url` points to a PDF through `url`, and `file` refers to a file through `file_id`.

```json
{
  "type": "document",
  "source": {
    "type": "base64",
    "data": "<base64-encoded PDF>",
    "media_type": "application/pdf"
  }
}
```